`clear_thinking_20251015` changes how earlier thinking is handled as soon as it appears in a request, even with no `keep` option. In that case `{type: "thinking_turns", value: 1}` applies on every model. A request that omits the strategy gets the per-model default instead. On Claude Haiku 5.5, for instance, omitting it keeps all prior thinking, while `{"type": "clear_thinking_20251015"}` alone limits thinking to one turn. The strategy is thinking block clearing, in the Claude API's context editing beta (header `context-management-2025-06-27`).